**Before and after: one rubric line in a Claude Managed Agents outcome**

A product-catalog export makes a compact case study. In Managed Agents (beta), the job is sent as an outcome: a `description` of the task and a rubric that a separate grader applies to each iteration.

*Before.* The rubric holds one line, "data looks good". The grader scores every criterion independently, and this one names nothing it can check. Vague criteria make the iterate, grade and revise loop noisy. Each `needs_revision` result sends the agent into another iteration. If the limit arrives first, the result is `max_iterations_reached`: grading ends, the agent may run one final revision, and the session then goes `idle`.

*After.* Each line states something that is either present or absent:

```python
RUBRIC_MD = """
- CSV has a numeric `price` column
- CSV has a `sku` column with no duplicate values
- The first row is a header row
"""

client.beta.sessions.events.send(
    session_id=session.id,
    events=[
        {
            "type": "user.define_outcome",
            "description": "Export the product catalog as a CSV file",
            "rubric": {"type": "text", "content": RUBRIC_MD},
            "max_iterations": 5,
        }
    ],
)
```

The verdicts arrive in `span.outcome_evaluation_end` events. The target is `result: "satisfied"`, which is terminal for the outcome and moves the session to `idle`.

Two fields on those events help compare the rubrics. `explanation` gives a text account of the result, in the style of "All 12 criteria met: ...". `usage` reports `input_tokens`, `output_tokens`, `cache_creation_input_tokens` and `cache_read_input_tokens`, and each event has an `id` and a `processed_at` timestamp for the record.